# Test plan for a command-line tool that signs in with Claude

The cases below target a CLI tool's handling of signing in with Claude. The feature is in beta and its behavior can change, so the plan is worth rerunning over time.

**Callback address**

- *T1.* With `http://localhost:*/callback` registered, start the tool on an arbitrary free port. Assert that `redirect_uri` contains that port number and never an asterisk. The asterisk is for registration only, where it means that any port is accepted.
- *T2.* If the tool also registers `127.0.0.1` or `[::1]` addresses, repeat T1 for each. All three local hosts are allowed for desktop and CLI apps, whichever client type they are.

**Nonce**

- *T3.* Assert that the generated `nonce` is random and 512 characters or fewer.
- *T4.* Feed the tool an ID token whose `nonce` differs from the one it sent, and assert that the tool notices. `auth.claude.com` echoes the value in the ID token. The parameter is only recommended, but once it is sent, checking it is required.

**Protocol options**

The discovery document publishes the options that sign-in supports, and three fields offer exactly one choice.

- *T5.* Assert that the tool uses the response type `code`, the response mode `query`, and the code challenge method `S256`. These are the sole entries in `response_types_supported`, `response_modes_supported`, and `code_challenge_methods_supported`.
- *T6.* Assert that the tool reads `authorization_response_iss_parameter_supported` as `true`.

**Identity**

- *T7.* Assert that the tool treats the `sub` claim as pairwise. No case is needed for `public`: `subject_types_supported` names it, but an app never receives it.